**Typed, dismissed, and unattended answers in a Claude Code mod**

A confirmation hook has to cope with users who type free text, users who dismiss the question, and `claude -p` runs where nobody can reply. Typed text comes back as the resolved value; a dismissal or a `claude -p` run causes a rejection. With a refusing default and a strict comparison to the approval label, only that exact text lets the command continue. These are the outcomes of `$.ui.ask`.

```javascript
let answer = 'Refuse'
try {
  answer = await $.ui.ask('Run this command? ' + e.command, ['Run it', 'Refuse'])
} catch {
  // answer stays 'Refuse'
}
```